**Does declaring the computer toolset force Claude to click something on every request? Also, I saw a plain sentence at the top of one response, so does that mean it skipped the tools?**

No to both. With `computer_toolset_20260801` in a Messages API request, a supporting model such as `claude-opus-5-6` first assesses whether acting on the desktop can help with the user's query. When it can, the response has `stop_reason: "tool_use"` and holds one or more `tool_use` blocks for member tools, the individual actions like `screenshot`. A `text` block may precede them in the same `content` array:

```json
"content": [
  {"type": "text", "text": "I'll open the web browser to find a picture of a cat."},
  {"type": "tool_use", "id": "toolu_017nJn3RgSCkTMwuZDb4uUov", "name": "screenshot", "toolset_name": "computer", "input": {}}
],
"stop_reason": "tool_use"
```

Check `stop_reason` and scan all of `content`, not only the first block.